**One system prompt line that keeps a list whole**

```text
When a quote or code block belongs to a bullet, indent it under that bullet so the list stays one list.
```

Add this to the system prompt if Claude Opus 5.6 leaves a quote or code block unindented at the end of a bullet, which splits the list. Anthropic's testing saw the problem most often in messages that the model wrote through a tool, and the line stopped the lists from splitting.